A market-research dashboard written in C# shows live progress from an Anthropic-hosted agent. When the connection drops, updates go missing, and the developer is improvising a fix.

Help exists in the `claude-api` skill, an open-source Agent Skill bundled with Claude Code. For Claude Managed Agents (beta), it documents creating persistent agents, starting sessions, streaming events and handling tool confirmations, with C# among its languages. Its client patterns include lossless stream reconnect, which addresses the missing updates. The others are the `processed_at` queued/processed gate, interrupt handling, file-mount pitfalls and credential handling.

Should the team consider another platform, the skill also covers which platforms support Managed Agents. On platforms that don't, the alternative is the Messages API with tool use. The developer can type `/claude-api` followed by a description of the dropped-connection problem.